**Targeting a workspace in OIDC token exchange from PHP**

Directing an OIDC federation token exchange at a particular workspace became possible in the Anthropic PHP SDK on 2026-05-05, with version 0.19.0. The release of the previous day, 2026-05-04, let developers set headers through environment variables and gave them helpers for MCP tools. Three authentication features arrived in it too: auth profiles, interactive OAuth and Workload Identity Federation. That earlier release was version 0.18.0.